**Is the version header mandatory for Get Workspace? Which value?**

It is optional. The Claude API's Get Workspace endpoint, `GET /v1/organizations/workspaces/{workspace_id}`, accepts a header named `anthropic-version` whose value is a string, and the header is not required. Anthropic's own example requests include it with the value `2026-10-21`, and they do so for the direct Claude API, for Claude Platform on AWS and for Google Cloud (Anthropic managed). In curl on the direct API, the header sits alongside your credentials:

```bash
curl https://api.anthropic.com/v1/organizations/workspaces/$WORKSPACE_ID \
    -H 'anthropic-version: 2026-10-21' \
    -H "Authorization: Bearer $ANTHROPIC_API_KEY"
```